Every row in a yoga studio manager's spreadsheet is off. Her processor's report shows a sale of 100.00, her books show a deposit of 97.00, and the same kind of gap repeats down the sheet.

The month-end-prep skill in Anthropic's small-business plugin addresses this with the rule "Compare net to net, or every line looks broken." The ledger records the net bank deposit, while the processor's report shows the gross sale. Matching those two directly makes every row show a discrepancy exactly the size of the fee. The figure to match is the processor's net payout, which is gross minus fees. If the fee on her 100.00 sale was 3.00, the net payout is 97.00, and it agrees with the deposit in her ledger.